One worker death from a preventable injury in the U.S. every 104 minutes is a U.S. Bureau of Labor Statistics estimate. Paired with it is the claim that under 5% of the huge volume of data produced by construction and mining sites ever leads to action. Both numbers appear as background to the challenge in Anthropic's customer case study about Presien and its use of Claude.